**On Admin API version `2026-10-21`, one of our Claude API keys has no workspace ID anywhere. I assume that means it belongs to the default workspace?**

That assumption is wrong: a key in the default workspace does carry an ID. Claude API version `2026-10-21` removed the `workspace_id` field from the API keys that Anthropic's Admin API returns and replaced it with `scope.workspace_id`. The new field holds the ID of the key's workspace, and that includes the default workspace.

The keys that have no `scope.workspace_id` are those scoped to the organization. So make sure you are reading `scope.workspace_id` and not the removed `workspace_id`, which no key returns on this version. Then write your code to cope with the field being absent, as it is for organization-scoped keys.